`prefix_mismatch_behavior` decides the fate of a Claude API request once it fails the prefix check. That check belongs to preserved thinking on models such as Claude Opus 5.6, and a thinking block (earlier reasoning sent back by your code) fails it when `system`, `tools` or an earlier message has changed. One choice gives the request a 400 error. The other has the API drop the thinking blocks that failed. Dropping gets around the error, but it has a cost.